**Two credentials keep coming up for self-hosted Claude Managed Agents workers and I mix them up. What does each one unlock?**

The first is the environment service key, `ANTHROPIC_ENVIRONMENT_KEY`. It authorizes the worker to poll your environment's work queue and to submit results back to sessions.

The second is the per-session `secret`, spelled `Secret` in C# and Go. A work item that your worker claims can carry one, and the worker uses it in place of the environment service key.

Memory stores are where the difference shows: access requires the `secret`, because the memory store endpoints reject the environment service key. Self-hosted sandboxes are in beta. If you use Managed Agents through a cloud platform, the worker authenticates with that platform's credentials instead of the environment service key.